**The `creating-financial-models` folder**

`custom_skills/creating-financial-models` is the directory that holds the Financial Modeling Suite, an example custom skill from the Claude Cookbook notebook "Building custom Skills for Claude" (October 15, 2025). Among its contents are two Python files: `dcf_model.py`, the discounted cash flow (DCF) valuation model, and `sensitivity_analysis.py`, the sensitivity analysis framework. The notebook's Python code builds the path to the folder like this, and it checks that the folder exists before uploading:

```python
from pathlib import Path

SKILLS_DIR = Path.cwd().parent / "custom_skills"
modeling_skill_path = SKILLS_DIR / "creating-financial-models"
```